The poll lease table, which records active poll subscriptions in a server SDK under SEP-3415 (MCP Events Extension, non-normative guidance, created 2026-10-05), is ephemeral SDK state and not protocol state. It is never persisted. After a server restart, the next poll counts as first sight again and `on_subscribe` fires again. This is correct, because the upstream listener has to be established again too. Server authors SHOULD therefore write `on_subscribe` to be idempotent.